Yuki is writing the request transformer for her company's LLM gateway, which takes Claude Code traffic in the Anthropic Messages format and calls Amazon Bedrock's InvokeModel API. Her first draft drops incoming headers and any body field she doesn't recognize, and she needs to know what must stay so that developers keep the server's check in auto mode.

To ask for Claude Code auto mode's server-side classifier review on InvokeModel, her transformer does two things:

1. It takes the values in the `anthropic-beta` header that Amazon Bedrock accepts, including the value for the review, and moves them into the `anthropic_beta` body field as an array.
2. It keeps the `safeguards` field in the request body.

The spelling differs between the two names: the header has a hyphen and the body field has an underscore. Bedrock's Converse API is not an alternative, because the review isn't supported there.